A Claude Enterprise Analytics API engagement or adoption endpoint returns a 400 error when you request a date that is not yet available, and the error names the most recent available day. Check that response instead of assuming a fixed publication time, since data arrives later when an upstream pipeline runs late and exact freshness varies by query. If data is still missing well past the typical 1-day lag, the usual cause is a data pipeline failure on Anthropic's side. Contact support if the gap persists.